An AI policy can fall behind what a company has approved in practice, and the evidence of that drift sits in earlier work product. Four kinds of saved output are examined to find it: use case registry updates, signed or approved vendor AI reviews, CONDITIONAL or APPROVED triage results, and AI Impact Assessments (AIAs). Claude is directed to read these four during a sweep by policy-monitor, a skill of the ai-governance-legal plugin in anthropics/claude-for-legal on GitHub.